**Narrow target, nearly untouched body**

Some Claude API retries allow very little freedom. The destination has to appear among the permitted fallback models of the model first requested. The reasoning already in the conversation, both `thinking` and `redacted_thinking` blocks, stays exactly as it was, since stripping it breaks the match. `fallbacks` comes out, and further changes must fit the fields-that-must-match rules. These constraints describe a retry of a refused request that carries a credit token to redeem fallback credit.